**The `ide` MCP server in the Claude Code JetBrains plugin**

`ide` is the name of a local MCP (Model Context Protocol) server that the Claude Code JetBrains plugin runs while it is active. The Claude Code CLI connects to it automatically. Through it, the CLI opens diffs in the IDE's native diff viewer, reads your current selection for `@`-mentions, and lets Claude read inspection diagnostics. It is hidden from `/mcp` because it has nothing to configure. Organizations that allowlist MCP tools with a `PreToolUse` hook still need to know it exists.